**Q: Install commands for Anthropic's Data Analyst plugin?**

There are two, run in this order:

```
claude plugin marketplace add anthropics/knowledge-work-plugins
claude plugin install data@knowledge-work-plugins
```

The first command adds the GitHub repository anthropics/knowledge-work-plugins as a plugin marketplace. The second installs the Data Analyst plugin from that marketplace. In the install command the plugin is identified by its short name, `data`, followed by `@knowledge-work-plugins`, and not by its full title. The plugin is primarily designed for Cowork, Anthropic's agentic desktop application, and it also works in Claude Code.